A genealogy tool feeds Claude hundreds of transcribed family letters at once, and its recorded prompts keep losing their beginnings. Months later the team adds a proxy in front of its monitoring platform, and big payloads start bouncing.

Both problems trace to one setting in Claude API OpenTelemetry tracing: the content limit for each span (a step in a trace), which is 0.75 MB by default in Full content mode. It moves in either direction.

- **Up, or removed:** do this when the observability platform accepts larger payloads, so long prompts and responses stay whole. Allow about 4 MB for a full 1M-token context window.
- **Down:** do this when the platform, or a proxy ahead of it, rejects large requests.

The Anthropic SDK setting is `traces.max_content_bytes`, spelled differently in some languages. For a Claude Console destination, it is **Maximum content size in MB**.